**Showing an old conversation without starting the agent**

After a user picks a session from a history sidebar, the main view has to display what was said. Doing so doesn't require launching the agent, because the Claude Agent SDK has already saved the conversation as a transcript file on disk. The Python function that reads it back is `get_session_messages()`, in SDK v0.1.51 and later. Given a session ID and the project directory, it reconstructs the chain of user and assistant turns and hands them back in order.

```python
from claude_agent_sdk import get_session_messages

for m in get_session_messages(clicked_session_id, directory="/path/to/project"):
    print(m.type)
```